**Preserve evidence first, then upgrade and rerun**

A sudden failure of all new Access Transparency events, each with an inclusion proof that misses the signed root hash, may mean the verifier is too old to rebuild the beta transparency log's newest leaf version. Before testing that, set aside the output and a copy of the state file. Then point the newest `axt-verify` release at the original `--state` file. Failures that outlast the upgrade are a security finding, and so are failures that came from the newest release to begin with.